**`ZOOM_ACCOUNT_ID` for RTMS: required in every mode, right?**

No. The RTMS reference in the partner-built Zoom plugin for Claude (anthropics/knowledge-work-plugins) ties the requirement for `ZOOM_ACCOUNT_ID` to one mode, Server-to-Server OAuth, which it abbreviates as "S2S OAuth mode". In that mode the variable is used for account-level RTMS token grants. The value comes from Zoom Marketplace, under the Server-to-Server OAuth app credentials. The reference's table lists other variables for OAuth mode and Video SDK RTMS mode, and it does not mark `ZOOM_ACCOUNT_ID` as required for either of them.